At a translation service, an engineer changed `RoleDigest` in a CloudFormation deploy, and the Claude Console's **Test setup** now says Anthropic could not assume the verify role. The stack that deployed successfully turns out to be months old, created well before he first deployed for this bucket.

He is setting up customer-owned storage on Amazon S3 for Enterprise Frontier Safeguards (EFS), a beta feature that keeps a workspace's Sealed Safety Data in his own bucket. With an older stack, `BucketName` on the **Outputs** tab decides the next step:

* **It shows another bucket:** the stack stays untouched, and he runs the **Connect storage** dialog's command for the bucket he is setting up.
* **It shows this bucket:** his deploy altered a stack that belongs to a different bucket. He runs nothing more and contacts his Anthropic account team at once.